**I teach in Texas. I assume the k12-check-for-understanding skill just maps TEKS to the closest Common Core standard?**

That assumption is mistaken. When a teacher names a state framework, such as TEKS, SOL, OAS, CA or MA, the k12-check-for-understanding skill in anthropics/k12-teacher-skills tells Claude to use that framework's own codes rather than a CCSS proxy. With the Learning Commons Knowledge Graph connector available, Claude passes the state as an extra argument to `find_standard_statement`, the call that looks up the standard:

```
find_standard_statement(code="<code>", academicSubject="Mathematics", jurisdiction="<state>")
```

For a teacher who names TEKS, that means the check is anchored to a TEKS code.